**Our cost dashboard for the Claude API reads the top-level token counts in `usage`. We use server-side compaction. Are those top-level numbers all I need?**

They aren't sufficient alone. When a request runs a server-side step, compaction being one example, the tokens for that step are itemized under `usage.iterations`. To account for such a request, add up the entries in `usage.iterations` instead of relying only on the top-level counts. This applies where the response carries that field, so have the dashboard check for it. It is also a reason to log the whole `response.usage` object per request: if your logger keeps only the top-level numbers, the itemized iterations are not there to sum when you profile spend.